**Q: Does Anthropic hold any certification for responsible AI?**

Yes. Anthropic says it was one of the first AI companies to earn ISO 42001 certification for responsible AI. The company makes this statement in its Enterprise AI Transformation Guide for Life Sciences, where it describes governance as core to how it builds. Anthropic adds that it publishes the policies, evaluations and risk reports behind its models, and its stated reason is accountability: publishing them lets customers hold Anthropic to them.